A fantasy-football newsletter generator ships as one container image. Its automated tests should send their Claude requests to a test server, and the team has been keeping a separate branch in which the address is hardcoded.

The branch is unnecessary. When the Anthropic Python SDK needs to reach a different server, the address can be passed as `base_url` to `Anthropic(...)` or supplied through the `ANTHROPIC_BASE_URL` environment variable. The variable fits this case because the address then lives in the test environment:

```bash
export ANTHROPIC_BASE_URL="http://my.test.server.example.com:8083"
```

The Python code creates its client without naming a server:

```python
import anthropic

client = anthropic.Anthropic()
```

Where the address should be written in the program itself, the alternative is `anthropic.Anthropic(base_url="http://my.test.server.example.com:8083")`.